**Q: Claude built me a decent weekly deck in the unified experience, but slide three needs work. Should I start over? And can I get this deck every week?**

Stay where you are. In unified Claude, which combines chat and Cowork on Claude Enterprise, you review what Claude made and ask for edits in the same conversation, so describe the change you want on slide three there.

To repeat the job, ask Claude to run the same task on a schedule. That works only if your organization has turned on scheduled tasks for you. A scheduled task that uses files or tools on your computer also needs that computer on and the Claude desktop app open.